Route-setting plans at a climbing gym come from a Claude Managed Agents agent that used to ask a stronger model for a second opinion. The developer deleted that line from her config file and pushed an update, yet threads named `anthropic.advisor` keep appearing.

That second model is the advisor, which the session's primary thread consults mid-turn. Her agent already has the `multiagent_20261001` type, where any setting missing from an update keeps its stored value. Deleting the line therefore told the API to change nothing. Removal has to be explicit, so she updates the agent with this block:

```json
{
  "multiagent": {
    "type": "multiagent_20261001",
    "advisor": { "type": "disabled" }
  }
}
```

The same rule works in her favor for the other two settings. She doesn't resend `subagents` or `workflows`, and both stay as stored. Multiagent orchestration is in beta and requires the `managed-agents-2026-04-01` beta header.